Replaying a stored conversation under an unrelated account loses reasoning when the thinking blocks came from Claude Haiku 5.5, Claude Fable 5.2, Claude Mythos 5.2, Claude Opus 5.6 or Claude Sonnet 5.6. Such blocks are usable only by the account that generated them and by accounts linked to it. For the first three of those models, the foreign block is dropped, and the Claude API (and Google Cloud Vertex AI, where the model is offered) names the cause `organization_binding_mismatch`.